**Q: Our business team keeps saying an asset purchase means we leave the seller's liabilities behind. Does Anthropic's corporate-legal diligence skill work from that assumption?**

No. The diligence-issue-extraction skill in the claude-for-legal repository notes that liability can transfer to the buyer even in asset deals. It names three doctrines through which that can happen: "de facto merger," "mere continuation" and "product line." The skill describes this as the analysis that surprises buy-side clients who think they are buying assets clean. The point appears in its successor liability instructions, which also have Claude flag matters such as products-liability claims and environmental cleanup obligations. Like every output of the plugin, the result is a draft for attorney review.